For a flight-school scheduling product on Claude Platform on AWS, a developer sketches an "add new instructor team" workflow: create a workspace, invite people, check the workspace's rate limits, and list its keys. Only the first step has an Admin API endpoint there. AWS offers just these:

- Workspaces: create, get, list, update and archive on `/v1/organizations/workspaces`.
- External keys for customer-managed encryption keys (CMEK), on `/v1/organizations/external_keys`.
- Telemetry destination endpoints.
- Compliance settings: get and update on `/v1/organizations/compliance_settings`, which read and change the Compliance API setting.
- Usage and Cost Analytics, in beta: `/v1/organizations/analytics/usage` and `/v1/organizations/analytics/cost`.

Member, invite, rate limit and API key endpoints are absent, so those steps can't be built on the Admin API on AWS. Calls use the platform's base URL and credentials.